A quality coordinator tracks open defects on a shared page. She once lost a deadline when someone updating an entry overwrote the whole line, and she fears a repeat when investigation results are added.

The `root-cause-capa` skill in Anthropic's Claude for Manufacturing plugin guards against this in the Quality Register. The `ncr-writeup` skill writes the row for a nonconformance report (NCR), keyed `<site>_<ncr_ref>`. Claude is told to read that row and add only what the investigation knows: the 8D (corrective action report) step reached, the leading cause labelled as a candidate, the supplier-caused flag, and the effectiveness-check date once one is committed.

Every field the skill does not own is carried forward. The escape clock, containment and recurrence belong to `ncr-writeup`, and blanking them would lose the deadline that matters. If the NCR was written elsewhere and no row exists, Claude creates one from the NCR it was handed.